**Connector (Claude Tag)**

A connector in Claude Tag is a service that Claude Tag reaches with a credential of its own. An Owner or a Claude Tag admin adds connectors on the **Claude's connectors** tab under **Claude's access**. Each connector holds one or more credentials, such as an API key for the service. These credentials belong to the agent identity, the service accounts Claude acts with, rather than to any user.